# Worked example: a 3pm reminder in a Claude Code session

A developer wants one nudge this afternoon to push a release branch. The `/loop` skill is for repeated prompts, so it is the wrong fit. In Claude Code, a one-time reminder is requested in natural language:

```text
remind me at 3pm to push the release branch
```

**Scheduling.** Claude creates a single-fire task and pins it to a specific minute and hour with a cron expression, then confirms when it will fire. The scheduling tool is `CronCreate`, which takes a 5-field cron expression, the prompt to run, and whether the task recurs or fires once. `CronList` would show the task with its ID, schedule, next run time and prompt, and `CronDelete` would cancel it by ID.

**Which 3pm.** Session-scoped tasks use the time zone of the machine or container running Claude Code. By the same rule, `0 9 * * *` is 9am in that zone. If the session runs in a container set to a different zone, the developer should read Claude's confirmation carefully.

**Firing.** The scheduler looks for due tasks every second and enqueues them at low priority. Suppose Claude is midway through a long response when the reminder comes due. The prompt does not interrupt; it waits for the current turn to end and fires between turns.

**Afterwards.** The task deletes itself once it has run. A relative time works the same way:

```text
in 45 minutes, check whether the integration tests passed
```